**Tool descriptions, evals and strict tool use in the Messages API**

Tool descriptions, evals and strict tool use are the three measures for getting Claude's tool calls right in an agent built on Anthropic's Messages API. A tool's description should tell Claude when to call that tool and also when not to call it. An eval, short for evaluation, tests the tool calls that the agent makes. Strict tool use is something the developer turns on. All three address whether tool calls are correct, which is a separate problem from waiting time or cost.